A QBR (Quarterly Business Review), in the call-types guide of the Common Room plugin's call-prep skill, is meant to review progress, align on strategy and deepen the executive relationship. Prep means analyzing 90-day signal trends and the breadth of adoption across teams. The guide says to lead with business outcomes, not feature usage, and to surface 1-2 surprising stats. It also calls for a forward-looking agenda that includes next-quarter goals.